`OTEL_LOG_ASSISTANT_RESPONSES` controls whether Claude Code's `assistant_response` OpenTelemetry log events carry the model's response text. Set `1` to include the text, or `0` to keep it redacted even when `OTEL_LOG_USER_PROMPTS` is set. When unset, it takes the value of `OTEL_LOG_USER_PROMPTS`. Claude Code honors it from the shell, user settings, or managed settings and ignores it in project and local settings.

```bash
export OTEL_LOG_ASSISTANT_RESPONSES="1"
claude
```